The owner of a commercial cleaning company wants to sort his clients by how dependably they pay. One client always settles on the exact day a bill is due, and he isn't sure whether that counts against them.

It doesn't under the invoice-chase skill, part of Anthropic's Small Business plugin. The skill defines "on time" as payment received on or before the invoice due date, so paying on the day itself qualifies. Customers then receive one of three scores, which decide the tone of reminder emails:

- `good-payer`: paid on time or early in ≥ 75% of invoices.
- `occasionally-late`: paid late in 25–50% of invoices, or fewer than 3 invoices on record.
- `repeat-late`: paid late in > 50% of invoices.

His due-day client is a `good-payer`, provided there are at least 3 invoices in the last 12 months of QuickBooks history.